It is 7pm, a client meeting has just ended, and an advisor still owes notes, a to-do list and a recap email. The Nevis wealth management platform has three Claude-powered workflows that cover those chores. AI Meeting Agents create the transcript, correct speech-to-text errors and generate the client meeting summary and notes. Smart Tasks automatically creates complete task items with titles, subtasks, descriptions and assignees. Smart Emails drafts context-aware messages that understand meeting history and adapt to each advisor's writing style. A financial advisor at United Capital described the result: "all my notes are there, my to-do list is up to date and there's a recap email ready for me to review and send to my client." Nevis selected Claude Opus 4.5 and Haiku 4.5 for its platform.